**`inferenceModelPricingEnabled` as the switch for the cost estimate**

`inferenceModelPricingEnabled` became the condition for Claude Desktop's pricing keys in a breaking change in v1.44121.1 (2026-09-02). From that release, `inferenceModelPricingMultiplier` and `inferenceModelPricing` applied only while `inferenceModelPricingEnabled` was `true` and were ignored otherwise. They no longer turned on the Usage page's cost estimate by themselves. Any managed configuration that sets one of them needs `inferenceModelPricingEnabled: true` to keep the estimate, since without it the page shows token counts only.